In her first week at an agency, a junior account coordinator is handed a Claude setup that already has an advertising plugin installed. She does not yet know how to pick the right client account or find the tasks the tool can perform. The plugin is Microsoft Ads by Markifact, and it ships with a component called `getting-started` for this stage. According to its description in the Claude marketplace, `getting-started` teaches how to use the Markifact plugin to discover and run marketing operations, select connections and accounts, and work with files. It is meant for onboarding or for guidance on the plugin's workflow, so it fits a newcomer like her as well as a colleague who needs a reminder of how the steps go.